The major version number of `@anthropic-ai/sdk`, the Anthropic TypeScript SDK, determines which Claude API version its requests use. Each major release adopts the API version that was current on the day that major version came out, and requests from that major version use it. Version 1.0.0 is the first SDK release to use API version `2026-10-21`, so releases before 1.0.0 do not send requests under that version.